Ownership of the code is a detail that changes how Claude Fable 5.2 handles a coding request. Anthropic tested small coding tasks with prompts that left ownership unstated. In those tests Claude Fable 5.2 tended to do two things: it added to the existing structure, and it reported problems near its change instead of fixing them. When reusing coding prompts from an earlier model, check whether they say who owns the code.